**We have Claude Tag in a lot of Slack channels, and auditing each channel's configuration by hand is painful. Can I script it?**

If you are a Claude Enterprise organization, yes. The Claude Tag API has been available in beta since October 23, 2026. Send the `experimental-claude-tag-2026-10-21` beta header and call the endpoints under `/v1/organizations/claude_tag/`.

Those endpoints do three jobs. They read and change Claude Tag settings on Slack channels and on Slack workspaces. They show which settings apply in a given channel and where each one comes from, which is the part your audit needs. They also attach Access bundles. Calls use an Admin API key with the `read:claude_tag` or `write:claude_tag` scope.